**What to enter when IT gives you a proxy URL and a token**

An HTTPS base URL like `https://llm-gateway.example.com` and an API token from your IT team are the two credentials that the Claude Office add-in needs to reach Claude through your organization's LLM proxy. Once you enter them and connect, the add-in verifies them with a test request to that proxy. Success takes you to the main add-in experience in Excel, PowerPoint, Word, or Outlook. In Claude for Microsoft 365, this is the LLM gateway path, chosen as Gateway on the sign-in screen.